**How to Review a Long, Non-English Contract with /review-contract**

These steps describe the use of /review-contract, the contract review skill in Anthropic's Legal Productivity Plugin, on an agreement that is both lengthy and written in a language other than English.

1. **Invoke the skill.** The contract can be supplied as a file upload, a URL or pasted text. The command has this form:

   ```
   /review-contract <contract file or URL>
   ```

2. **Answer the language question.** For a contract that is not in English, the skill instructs Claude to point this out and ask which the user prefers: a translation, or a review conducted in the contract's original language.

3. **Respond to the offer about length.** At 50 or more pages, a contract counts as very long. The skill has Claude offer to begin with the most material sections and to do a complete review afterward.

4. **Read the report in sequence.** The output format has five sections, which appear in this order:
   - Contract Review Summary
   - Key Findings
   - Clause-by-Clause Analysis
   - Negotiation Strategy
   - Next Steps

5. **Send the analysis to counsel.** The skill tells Claude to remind the user in every case that the analysis should be reviewed by qualified legal counsel before it is relied upon for legal decisions. The plugin assists with legal workflows but does not provide legal advice.

The plugin's README adds a caution about jurisdiction. Its default playbook examples reflect U.S. legal positions, and a team operating under a different legal system must customize the playbook in `.claude/legal.local.md` before relying on the plugin's analysis.